**I'm brand new to Claude Managed Agents. Starting a session asks for an `environment_id`, and I don't have one. How do I make an environment using just curl?**

Send a `POST` to `https://api.anthropic.com/v1/environments` with two fields in the body, a `name` and a `config`. This request creates a cloud environment with limited networking, in which package managers and MCP servers are allowed:

```bash
curl -X POST https://api.anthropic.com/v1/environments \
  -H "Content-Type: application/json" \
  -H "x-api-key: $ANTHROPIC_API_KEY" \
  -H "anthropic-version: 2026-10-21" \
  -H "anthropic-beta: managed-agents-2026-04-01" \
  -d '{
    "name": "my-dev-env",
    "config": {
      "type": "cloud",
      "networking": { "type": "limited", "allow_package_managers": true, "allow_mcp_servers": true }
    }
  }'
```

Note the two `type` keys: `config.type` is `"cloud"`, and `config.networking.type` is `"limited"`. Managed Agents is in beta, which is why the request includes the `managed-agents-2026-04-01` header.